Someone writing an open-source maintainer bot wants to sketch the message history for a four-minute test run before coding the loop. With async tools on the Claude Messages API, which Claude Opus 4.8 and newer support, the application acknowledges a slow call at once and reports later. A typical history has five messages:

1. The user states the task.
2. Claude sends a `tool_use` block for `run_tests`.
3. A `user` message answers it with a `tool_result` carrying `status: "running"`.
4. Claude writes a short text and calls the `wait` tool.
5. A `user` message holds the `wait` result and the final test result.

The request sent right after the slow call contains the first three messages only. The request after the tests finish contains all five. Both use the same `tools`, including `{ "type": "wait_20261101", "name": "wait" }`. Claude may also call other tools or end its turn after message 3.